**Honest question from a skeptic: how is Postman's Agent Mode any different from a chat window stuck onto a dev tool?**

The difference, as Anthropic's case study describes it, is context and action. Agent Mode, Postman's Claude-powered assistant, works with full context of the developer's workspace: collections, environments, tests, API history, and the underlying code in native Git and filesystem workflows. It is also wired to real operations in the product. Postman CEO Abhinav Asthana said, "It connects model reasoning to real Postman operations like creating collections, updating tests, modifying specs, and working with Git and the filesystem." He added that using context from existing collections lets developers reduce manual work while maintaining organizational standards and quality.